**New to evals: where do the test prompts even come from?**

*I built a feature on the Claude API and want to measure whether my prompt changes help, but I have no test set.*

Work down this list and use the first source that is available and that you're comfortable using:

1. Production transcripts or logs, which have the highest fidelity.
2. Bug reports, support tickets or "this went wrong" examples.
3. Examples that you, the app's developer, write by hand.
4. Inputs synthesized from the codebase, which have the lowest fidelity.

Availability alone doesn't settle the choice. Logs have to be usable in practice, so check retention policy and personal data before pulling them. Hand-written examples work as a seed, and synthesized inputs need a few real examples to anchor them.